Writing a postmortem, an engineer at a video streaming company looks for every Claude request affected while the prompt-screening service was down. She finds a single event at the start, then silence, and nothing marking when screening came back.

That pattern is expected from Inference hooks, the Claude Enterprise feature that gets verdicts from your AI security server. Sustained server failures trip a circuit breaker that stops enforcement. While it is tripped, no per-request Inference hooks activities are recorded in the Activity Feed. The `inference_hooks_circuit_breaker_tripped` activity, which requires the Compliance API to be enabled, is the feed's record of that window.

The breaker's automatic recovery, in which Anthropic's background test request receives a valid verdict and enforcement resumes, isn't recorded in any mode. Her timeline can take the trip from the feed but should not wait for a recovery event there.